When caption status changes in a Zoom Video SDK for Web session, the app can learn the new state from one event. Whether auto-captioning is enabled appears in `autoCaption`, and whether translation is active appears in `translationStarted`. The caption language comes as a name in `language`, with a language code in `lang`, and the session's transcription language is in `sessionLanguage`. The transcription guide in the Zoom plugin for Claude names this event `caption-status`.

```javascript
client.on('caption-status', (payload) => {
  const { autoCaption, language, lang, sessionLanguage, translationStarted } = payload;
});
```